**Our custom connector has tools that only look things up. Why does Cowork treat them like write tools?**

*I assumed anything read-only would be left alone.*

What the tool does in practice isn't what counts; the connector's labeling is. On Claude Team and Enterprise plans with Chat and Cowork as separate options, the setting **Allow "Always allow" for connector tools** (off by default) governs whether members can skip per-task approval for tools that make changes. A read-only tool escapes that gate only if its connector annotates it as read-only. Most custom connectors carry no such annotations, and on those connectors every tool is gated, lookups included. With the setting off, members approve those tools per task, apart from scheduled tasks and tasks on a member's computer in Automatically approve mode, which the setting doesn't cover.